**Who decides how instruction files reach the model in Claude Code**

Delivering instruction files to the model is the Claude Code engine's job, not a plugin's. The engine builds `claudeMd` with a preamble and framing of its own and names each file it includes. A plugin's role is narrower: its hook receives the files as `{ path, kind, content, parent? }` entries, ordered as they load and labelled `managed`, `user`, `project`, `local` or `memory`, and returns an altered list. The event through which this exchange happens is `prompt.context`, which the agents-md plugin uses to add `AGENTS.md`.